In the Claude Cookbook, "Dreaming with a dynamic workflow" demonstrates a custom alternative to built-in Dreams, the Claude Managed Agents research preview on the Claude API that curates agent memory from past sessions. Following the recipe, a developer builds a dream with prompts and models of their own choosing. The developer also settles when it runs, which transcripts it reads, and what it does with them.